**Q: Thinking of writing a repair step that closes missing braces whenever the stop reason is `schema_enforcement_failed`. Good idea, or am I missing something?**

Skip the repair step and discard the response. Claude Opus 5.6 and Claude Sonnet 5.6 return `stop_reason: "schema_enforcement_failed"` when structured output never matched your JSON schema, and nothing in that Claude API response should be used.

There may be nothing to repair, since `content` can be empty. When JSON is present it can be cut short, and added braces don't restore the missing values. Tool calls are the most serious case: any `tool_use` block in such a response must not be run. In Python, the check comes before any parsing or tool dispatch:

```python
if response.stop_reason == "schema_enforcement_failed":
    return None  # use no content, run no tool calls
```